**Seeing how cache writes divide by lifetime**

Ravi prepares a monthly usage report for a legal-drafting product built on an agent. His spreadsheet has one column for input tokens written to the prompt cache, and his manager wants to know how many went to the short-lived cache and how many to the longer one. So far he has estimated.

The Claude Agent SDK for TypeScript reports the split. Version 0.3.311 added two fields to `ModelUsage`, the type that carries a model's token counts:

- `cacheCreationEphemeral5mInputTokens`, for the 5-minute lifetime
- `cacheCreationEphemeral1hInputTokens`, for the 1-hour lifetime

They divide the existing `cacheCreationInputTokens` figure by cache lifetime. Ravi can record both as new columns once the product runs version 0.3.311 or later. Because they are a breakdown of `cacheCreationInputTokens`, he should not add them on top of it, or the same tokens would be counted twice.